`agent.tool_use` is a session event in Claude Managed Agents (beta, Claude API). It is emitted when the agent invokes a built-in agent tool. The event always has `id`, `name` (the agent tool being used), `input` (a map) and `processed_at`. Three more fields are optional: `evaluated_permission`, `evaluation` and `session_thread_id`. The List Events endpoint returns these events, and its `types[]` filter narrows the results to them:

```
GET /v1/sessions/{session_id}/events?types[]=agent.tool_use
```